Every thirty minutes, a timer in a server-monitoring agent asks Claude to condense the incident conversation. Most attempts succeed, but the API rejects the ones that fire while a slow log query is still running.

The timer triggers on-demand compaction, a beta of the Claude API (header `compact-2026-09-04`) where a request with `"compaction": {"type": "summarize"}` returns a summary block rather than a reply. In the failing cases, the last `assistant` turn in the history ends in a tool call that has no result yet. The API rejects a compaction request in that state: the tool results for that turn have to be sent first.

The fix is to let the timer only raise a flag. The agent finishes the log query, sends its tool results, and issues the compaction request once the turn is complete.